A senior partner reviewing a colleague's proposal has one question: if these changes were made, how close would each part of the family's portfolio come to its target?

The portfolio-rebalance-review skill in Anthropic's Claude for Financial Advisors plugin answers that in the "Before / After" section of its drift-analysis template. The section comes directly after the draft rebalance plan and is a four-column table:

```
| Asset Class | Target % | Current % | After Draft Plan % |
|---|---|---|---|
| | | | |
```

Reading across a row, the partner sees the target share for an asset class, the share the household holds now, and the share it would hold after the draft plan. The table appears on a full rebalance prep only. On an analysis-only pass there is no draft plan, and "Before / After" is omitted.